A before-and-after pair exposes the implicit rules behind an edit. Rewrite a poorly written paragraph on your own, paste both versions into a chat with Claude, and request the rules you followed. Check each one against your own judgment, then say which should be changed, dropped or added. The agreed list becomes the content of a skill, a set of written instructions that Claude opens for matching jobs.